Kwame runs an IT support business and has little patience for assistants that end every answer with a long menu. Earlier in today's session he turned down help with updating his contact records, and he does not want to be asked again.

The lead-triage skill in Anthropic's Small Business plugin limits its closing offer, the suggestions Claude makes after ranking leads. The main suggestion is usually "call list" (`/call-list`). Up to two others are allowed when they fit: "write this outreach" (`outreach-composer`) or "update the CRM" (`crm-autopilot`). The quoted words are trigger phrases the owner can say.

Two limits apply. The skill tells Claude never to offer more than three next steps in total, and never to re-offer something the owner already declined that session. Since Kwame declined the CRM update, "update the CRM" is left out of his closing offer.